Each planning step ends in one of two outputs: more questions for workers, or a conclusion. If the goal is not yet fully established, the judge writes at least 1 query file and at most the round's cap, numbered consecutively as `DIR/round{r}_q1.md`, `DIR/round{r}_q2.md` and onward (DIR is the run directory, r the round). Only when the material fully establishes the goal does it write no queries and instead leave one line, naming where the goal is established, in `DIR/round{r}_DONE.md`. A step that raises the goal to a more significant statement cannot also write that file. This is how `/math-proof:siege`, in Anthropic's math-proof plugin, works.